bunq uses Claude to automate the verification processes involved in onboarding new users. According to Anthropic's customer story about the European neobank, account opening once took days, with paperwork and branch visits, and was reduced to 5 minutes. bunq's ML Engineering Lead said of new users, "Instead of waiting days or visiting a branch, they're up and running in minutes."